**Zoom Cobrowse SDK initialization settings**

The settings reference of the `zoom-cobrowse-sdk` skill (`references/settings-reference.md`) documents the initialization settings of the Zoom Cobrowse SDK, Zoom's web co-browsing toolkit. The skill is part of the partner-built Zoom plugin for Claude in the GitHub repository anthropics/knowledge-work-plugins. Its index names five settings:

```
allowAgentAnnotation
allowCustomerAnnotation
piiMask
remoteAssist
multiTabSessionPersistence
```

Two of the five concern annotation, with one named for the agent and one for the customer.